**The "Document editing process" example for DOCX**

"Document editing process" is a sample workflow for an Agent Skill on Claude Platform that changes a DOCX file through its XML. Claude edits `word/document.xml` and validates immediately:

```bash
python ooxml/scripts/validate.py unpacked_dir/
```

If that fails, Claude fixes the XML and validates again. Only after validation passes does the rebuild run:

```bash
python ooxml/scripts/pack.py unpacked_dir/ output.docx
```

The sixth and final step is to test the output document.